**Looking for multi-agent work on the wrong dial**

Grace is auditing a large logistics codebase and wants the job split among several agents. A coworker mentioned ultracode, and she assumed it was a notch above max on the slider that controls how hard Claude Code works. She also expects she must turn that slider all the way up before it will function.

Neither assumption holds. Ultracode is a Claude Code setting in its own right and is not an effort level. For substantive tasks, it has Claude orchestrate dynamic workflows, which fan work out to multiple agents. That matches what Grace wants for her audit.

The effort level, which tells the model how many resources to spend on a task, remains a separate choice. Ultracode works at whichever effort level the session runs at, so Grace can leave effort at the default, or adjust it with `/effort`, according to the audit's complexity.